**Converting a list of survey comments into a Claude Haiku 5.5 batch job**

A team has a Python list of survey comments to label and no need for instant answers. The Message Batches API suits this, because it processes requests asynchronously with a 50% cost reduction on all token usage and accepts up to 100,000 requests or 256 MB per batch.

The conversion starts by turning each comment into a `Request`, the SDK's wrapper for one batch entry. A list comprehension over `enumerate()` does it, and the index gives every entry its own `custom_id`.

```python
import anthropic
from anthropic.types.message_create_params import MessageCreateParamsNonStreaming
from anthropic.types.messages.batch_create_params import Request

client = anthropic.Anthropic()
comments = ["Checkout was quick.", "The app froze twice.", "It does the job."]

requests = [
    Request(
        custom_id=f"classify-{i}",
        params=MessageCreateParamsNonStreaming(
            model="claude-haiku-5-5",
            max_tokens=1024,
            output_config={"effort": "low"},
            messages=[{
                "role": "user",
                "content": f"Classify as positive/negative/neutral (one word): {text}"
            }]
        )
    )
    for i, text in enumerate(comments)
]

batch = client.messages.batches.create(requests=requests)
```

Two parameters need explaining. A limit of 1024 tokens looks generous for a single word, but Claude Haiku 5.5 thinks by default, and that thinking is counted toward `max_tokens`. The limit therefore has to leave room beyond the label, and 1024 is the value Anthropic uses in its own batch classification example. Effort is set per request through `output_config`, inside `MessageCreateParamsNonStreaming`; Anthropic's example pairs `claude-haiku-5-5` with `{"effort": "low"}`.

Preparing and creating are the first two of four steps. The third polls `client.messages.batches.retrieve(batch.id)`, pausing with `time.sleep` between calls, until `processing_status == "ended"`. The fourth loops over `client.messages.batches.results(batch.id)`.